**Which cloud should serve Claude in GitHub workflows?**

An engineering manager at a retailer, Amara, has accounts on more than one cloud and must decide where the Claude calls from her GitHub automation should go. She expects a long comparison of three unrelated setup procedures.

The Claude Code GitHub Action calls the Claude API by default and supports three cloud providers as alternatives: Amazon Bedrock, Google Cloud's Agent Platform and Microsoft Foundry. The deciding question is where her organization already has Claude model access, and that provider is the one to use. If her teams already reach Claude models on Bedrock, she picks Bedrock.

The setup steps differ only in the cloud-side configuration. On any of the three, Amara creates a GitHub identity, the cloud trust configuration, repository secrets and a workflow file, and names the provider with one input on the `anthropics/claude-code-action` step.